`/claude-api migrate`, part of the `claude-api` Agent Skill, swaps model IDs when it moves a codebase to a newer Claude model. The swap works across all supported languages and includes typed SDK constants:

```text
Model.CLAUDE_OPUS_4_8 → Model.CLAUDE_OPUS_5_5
```

Before editing, the subcommand classifies each file as one of three kinds: a caller, a model definer, or an opaque string reference.